**Troubleshooting: the Claude Science desktop app is no longer accessible**

*Symptom.* You used the standalone Claude Science desktop app, you can no longer get into it, and you are worried about the work you saved there.

*Cause.* The standalone app has been closed. The cutoff date depended on the plan:

- December 16, 2026 was the general end of access.
- January 8, 2027 was the end of access for Enterprise.

Claude Science itself continues, and it now lives in Claude.

*A likely wrong guess.* While it was running, the desktop app authenticated with Anthropic's servers using OAuth tokens, the credentials associated with logging in to a Claude account. That makes it tempting to read a lockout as a token problem. Compare today's date with the cutoff for your plan first. Once that date has passed, the closure is enough to explain why you have no access.

*Is my work gone?* No. The end of access does not delete what you saved in the Claude Science desktop app.

*Resolution.*

1. Go to claude.ai/move-claude-science.
2. Add your saved work from the desktop app to Claude.
3. Continue with Claude Science in Claude.

Anthropic also provides a migration FAQ about the move. The help article "Logging in to your Claude account" on support.claude.com explains how users authenticate with OAuth tokens.